A mobile developer named Tomás splits each feature into several small branches stacked on top of one another, which he manages with Graphite. After updating Claude Code he asked for a review, and the findings covered only the branch that he had checked out. The branches beneath it went unexamined.

This narrower scope is intended. Claude Code 2.1.347 (December 14, 2026) changed `/code-review` so that, when it is run with no target, it reviews only the current branch of a Graphite or git-town stack. The bare command suits Tomás when he is polishing one layer. Before he lands the whole feature, he names a wider target to get all of the stack reviewed:

```
/code-review origin/main...HEAD plus uncommitted changes
```

A teammate who stacks branches with git-town gets the same default and uses the same command for the full stack.